**Q: I fetched the first page of Claude Tag Slack workspaces without inherited settings. Can I reuse the cursor and switch `include_inherited` on for the next page?**

No. On the Claude API's beta List Slack Workspaces endpoint, `GET /v1/organizations/claude_tag/slack_workspaces`, a `page` cursor resumes only a request that uses the same `include_inherited` value. That parameter, when set to true, makes each workspace's `settings` hold what applies in the workspace. A cursor from a listing made without it cannot continue a listing made with `include_inherited=true`, and the reverse also holds. Choose the value before you start paging and keep it on every request. To change it, begin a new listing without the old cursor.